Late on a Friday, a DevOps contractor named Owen is debugging an upload for a Claude Enterprise client. His cURL command attaches every skill file under a form field called `files`, the files exist on disk, and yet the server behaves as though he attached nothing.

The cause is the part name. Create Plugin (`POST /v1/organizations/plugins`), the upload endpoint of the Claude Plugins API, expects each file part of the `multipart/form-data` body to be named `files[]`, with the brackets. A part named plain `files` is not read. The working cURL pattern also sets the filename to the file's path within the Plugin:

```bash
-F 'files[]=@SKILL.md;filename=skills/review-pr/SKILL.md'
```

Owen repeats the option for each file, including the required manifest at `.claude-plugin/plugin.json`. The Plugins API is open to Claude Enterprise organizations only, excluding Claude Console organizations and organizations with HIPAA readiness enabled.